Teach For America played a central role in shaping AI Fluency for K-12 Educators, the Claude Academy course that it developed in partnership with Anthropic. It contributed examples from real classrooms. It also applied its pedagogical expertise, meaning its knowledge of teaching practice, so that the material reflects how educators actually teach and learn.